Approving or denying Claude's tool use from somewhere other than the terminal is possible when the approval prompts are forwarded through a Claude Code channel, an MCP server that connects outside systems to the session. The channel needs a trusted sender path, and it has to opt in. This capability is called permission relay. Like the rest of the channels feature it is in research preview, with explicit enablement required for Team and Enterprise organizations.